**Code Mode and mods that hook tool calls in Claude Code**

Code Mode in Claude Code used to refuse to start when an installed mod hooked tool calls. Version 2.1.327, released November 17, 2026, removed that refusal, so such a mod no longer blocked Code Mode from starting. Administrators kept their control over the feature: an administrator can still keep Code Mode off in managed settings.